A ticket on a cloud-cost analysis team reads: "Add the flag that makes the agent always divide big reviews among helpers." The engineer who picks it up cannot find such a flag.

None exists. On the Claude API, standing multiagent fan-out is not a parameter. The documented pattern, called an orchestration mode, is assembled from three existing pieces:

1. **Effort level.** Each request runs at a documented effort value such as `xhigh`.
2. **Mode reminder.** A mid-conversation system message tells the model that the mode is active. This requires a model and platform that support such messages.
3. **Standing consent.** The description of the orchestration tool says that, while the mode is on, the model should author and run a workflow for every substantive task without asking first.

The ticket therefore becomes three small tasks. It also needs a cost note, since one request can spawn many subagent conversations.